**How do I match citations to lines when Claude answers one field per line?**

*I asked Claude for "field: value" lines with citations enabled and expected one text block per line. Instead the name and the value arrive in separate blocks. How should I reassemble them?*

Don't rely on blocks lining up with lines. In a cited Claude API response, a cited block may contain just a value or an entire line. Go through the `text` blocks in order, append each one's text to the current line, and open a new line at every newline character. Give a block's `citations` to each line that contains some of its text.

```python
def build_lines(content):  # content: response blocks as dicts
    lines = [{"text": "", "citations": []}]
    for block in content:
        if block["type"] != "text":
            continue
        for i, part in enumerate(block["text"].split("\n")):
            if i > 0:
                lines.append({"text": "", "citations": []})
            if part:
                lines[-1]["text"] += part
                lines[-1]["citations"] += block.get("citations") or []
    return lines
```